# Questions and answers: configuration in Claude Code self-hosted environments

**Who can turn the feature on?** An Owner, by enabling **Allow self-hosted environments** on the **Cloud environments** admin page (claude.ai/admin-settings/cloud-environments). It is a public beta for Team and Enterprise plans.

**What happens with no configuration?** The runner process that you deploy on your infrastructure clones the cloud session's repository, spawns Claude Code, and cleans up. Wrapper scripts, lifecycle hooks, and on-demand runner spawning let you change those defaults.

**Where does a session's config come from?** The runner snapshots its host's config at startup and writes each session's `CLAUDE_CONFIG_DIR` from that snapshot when the session starts. Writes there affect that session only. The directory is left under `<base-dir>/_sessions/` afterward unless the runner runs with `--remove-session-state`.

**How does a session find the MCP servers that the control plane delivers?** With Claude Code v2.1.299 or later, `CLAUDE_CODE_REMOTE_MCP_CONFIG` gives the path to a file in `CLAUDE_CONFIG_DIR` that holds them. The runner sets it along with `CLAUDE_CODE_REMOTE` and `CLAUDE_CODE_ENVIRONMENT_KIND`, and a wrapper that rebuilds the child's environment must pass all three unchanged. If `CLAUDE_CODE_REMOTE` gets through but either companion doesn't, the child stops those stdio, HTTP, and SSE servers, added by the wrapper through `--mcp-config`, that an update of the delivered servers omits.

**Can a wrapper send inference to another provider?** It should not override `ANTHROPIC_BASE_URL`. The control plane supplies that value per session, normally `https://api.anthropic.com`, and other providers don't accept the Anthropic-issued OAuth token that the session uses for inference.